`prefix_mismatch_behavior` controls how the Claude API responds when the preserved-thinking prefix check finds that history before a `thinking` block was edited. Its defaults differ by model and by surface. Left unset, the field can mean that the check is only recorded, as `thinking_mismatch_allowed`, and a later request can get a 400 instead. Production code should set it explicitly and monitor the `input_transformations` entries or the 400s. Responses include `input_transformations` only with the `thinking-binding-controls-2026-08-01` beta.